Marta maintains a TypeScript service and keeps finding new files in her repository after long Claude Code sessions. She wants a script to see each file, and its text, before it lands on disk.

A Claude Code `PreToolUse` hook fits this. A hook is a handler that runs automatically at a set point, and this event fires before a tool call. Matched on `Write`, the tool that creates or overwrites a file, the hook receives `tool_input` with two strings: `file_path`, the absolute path of the file to write, and `content`, the text to be written. A command hook reads this JSON from stdin. On Windows the path has backslashes, so she normalizes it before comparing.

```python
import json, sys

data = json.load(sys.stdin)
path = data["tool_input"]["file_path"].replace("\\", "/")
content = data["tool_input"]["content"]
```